**Q: I've built entity pipelines before, so I assume the knowledge graph guide in the Claude Cookbooks merges duplicate entities by comparing how similar their names look. True?**

It doesn't work that way. "Knowledge Graph Construction with Claude" uses Claude-driven deduplication in place of string-similarity heuristics. The guide builds a knowledge graph from unstructured text end-to-end, through named entity recognition, relation extraction, entity resolution, and multi-hop querying, which means answering questions that follow more than one relation in the graph. For extraction it relies on structured outputs, so that what is extracted is validated against a schema. It is one of the Capabilities guides in the GitHub repository anthropics/claude-cookbooks.